**Q: If I leave `scope` empty on the Microsoft 365 connector, what does it ask for?**

It requests Claude Desktop's default set of read scopes. In Claude Desktop on 3P (third-party), the bundled Microsoft 365 connector is turned on by an entry in `managedMcpServers` with `server` set to `microsoft365`. The `scope` attribute of that entry is an optional string that sets what the server may request when a user signs in. Leaving it blank is valid and gives you those default read scopes. Fill it in when you want to decide for yourself what the server may request at sign-in.